**Device, host and session file: the three parts of a resume in Claude Desktop**

Resuming a saved session in a Claude Desktop SSH remote session depends on three things: the device that runs Claude Desktop, the host that runs Claude Code, and the session file on that host. The error `This session can only continue on Amazon Bedrock.` asks an administrator to confirm that all three still meet the conditions for resuming. The shorter `Couldn't resume that session.` also leads to a check of those conditions.

File problems have their own messages. `That session's file is missing or didn't pass a safety check.` means looking under `~/.claude/projects` on the host to see that the file exists, and reading its owner and mode. `This session's file or folder on the host is missing or didn't pass a safety check.` adds an earlier step: the folder that the session ran in has to exist, and the SSH user has to be able to enter it.

Device and host problems show in `main.log`, in the device's logs directory. For a Linux or macOS host, the newest line containing `[SSH] Whether conversations on <host> may be resumed here:` ends in a result word, and `bound` marks a qualifying host. Before Claude Desktop 18.19841.0, the text to find is `[SSH] Whether Claude Code on <host> goes to Amazon Bedrock and is held to it:`.

Two result words point at the device. With `install_lacks_bedrock`, it isn't set up to send requests straight to Amazon Bedrock, and with `preinstalled`, it has `sshHostProgramsPreinstalled` on. A third, `credential_stays_here`, combines two facts: the credential kind doesn't work on a remote host, and the host's managed settings name no launcher.